**Q: What actually goes wrong if all our agents share one API key?**

Anthropic's announcement of Workload Authorization Grant (WAG), dated December 8, 2026, names three problems that come up when credentials aren't tied to a single agent. The first is attribution: the system receiving a request has no way to tell which agent is calling. The second is excess privilege, since agents often end up with more access than they need. The third is revocation: to cut off one agent, you have to replace the key for every agent using it. WAG, an open standard built on OAuth, answers these by giving each agent its own short-lived credential instead of a shared key.